The status of thinking titles is the same wherever they are offered: beta, on the Messages API only. Titles are short lines, streamed while Claude thinks, that say what it is working on. The Claude API, Amazon Bedrock (including its `bedrock-runtime` endpoint), Claude Platform on AWS, Claude Models on Google Cloud in both the Anthropic managed and Google managed forms, and Microsoft Foundry all list them as beta. The required header is `thinking-display-titles-2026-12-01`, and Managed Agents has no support for the feature.